Each season an orchestra adds new concert series, and its developer wants the choices that staff pick from when labeling Claude projects to stay in step with the season calendar.

Those choices are the values on a project tag key's list. A tag key is the label category, and the Claude Admin API has four endpoints for keys and their lists, all under `https://api.anthropic.com/v1/organizations/apps`:

```
GET  /project_tag_keys
GET  /project_tag_keys/{project_tag_key_id}
GET  /project_tag_keys/{project_tag_key_id}/values
POST /project_tag_keys/{project_tag_key_id}/values
```

In order, they list the keys, get one key, list a key's values and add a value. The sync can find the "series" key, compare its values with the calendar and add the missing ones. The key has to exist already, because the Admin API can't create tag keys or projects. These endpoints are in beta, with the beta header `ce-project-tags-2026-10-09`.